**`BetaLocalFilesystemMemoryTool`: which SDKs include it**

`BetaLocalFilesystemMemoryTool` ships with two Anthropic SDKs, Python and TypeScript. It is a finished handler for the Claude API memory tool, the client-side feature that lets Claude 4 and later models save files across conversations, and it stores those files on the local filesystem. For a different backend such as a database, subclass `BetaAbstractMemoryTool` in Python or use `betaMemoryTool` in TypeScript. SDK memory helpers live in the beta namespace, while the memory tool works without a beta header.